**Q: Sol the tomato talk: what's in it? Did anything go wrong?**

Yes, something went wrong, and the talk covers it. "Claude and Sol the Trophy Tomato," a Code with Claude session about Claude keeping a tomato plant alive for 100 days, lists three topics in its description. One is the architecture of the system in which Claude tended the plant. Another is a crash on Day 30 of the 100-day run, which the description calls "the Day-30 crash." The last is what the description terms "emergent care behavior." Despite that crash, the description still credits Claude with keeping the plant alive for the whole 100 days with zero human intervention.